**Q: When exactly does Docker Compose throw away a session's files in self-hosted Claude Managed Agents?**

The stack removes the session's `/workspace` volume, along with every file in it, on a schedule that depends on the session's state:

| Session state | When the volume is removed |
| --- | --- |
| Archived | Within about 1 hour |
| Deleted | Within about 2 hours |
| Idle with no tool call waiting | 7 days after its last turn |
| Ended by a failure | 7 days after its last turn |

The failure case overrides archiving. If a session ended by a failure and you then archive it, the volume still goes 7 days after the last turn. These timings apply to Docker Compose only, and Kubernetes follows a different rule.